**Reading transcripts when a customer-managed key is unusable**

If a Claude Enterprise organization's customer-managed encryption key can't be used, for instance after revocation, a request to the Compliance API endpoint `GET /v1/compliance/apps/sessions/local/{session_id}/messages` fails with 503 Service Unavailable. It does not come back as messages marked unavailable. A per-message reason for this situation has been reserved but is not sent today. A forward-compatible client includes a branch for it anyway, under provenance type `content_unavailable`, and the reason is named `cmek_key_revoked`.